**Keeping the Anthropic SDK from refreshing a customer's token in a sandbox**

With Linked billing in the Claude Platform OAuth beta, your back end refreshes a customer's tokens and the agent's sandbox holds only the access token. The SDK in the sandbox therefore shouldn't expect a refresh token or try its own refresh. Giving the profile a `client_id` would trigger both, so omit that field. What remains, stored at `configs/customer.json` in the sandbox's configuration directory, is a version and the `user_oauth` authentication type:

```json
{"version": "1.0", "authentication": {"type": "user_oauth"}}
```